A busy service that calls the Claude API every few seconds keeps its own prompt cache warm. Its first real request creates the entry, and each later one arrives before the entry's time to live (TTL) runs out and reads it. Whenever requests are spaced at or under the TTL like this, an added warm-up call would be nothing but an extra cache write. Pre-warming with `max_tokens: 0` should be skipped for such traffic.